An admin who needs to limit what automated pull request reviews cost can set a monthly organization cap on total spend across all reviews, and can switch reviews on only for chosen repositories. To follow usage, the admin has an analytics dashboard showing total review costs, acceptance rate and the pull requests reviewed. Anthropic provides these controls for Code Review in Claude Code.